A beekeeping co-op wants one app to do two jobs. Members photograph several pages of a hive inspection notebook, and the app should pull the dates and counts into a table. Members also film the hive entrance and want a description of the activity. The developer's prototype, built on an older Claude model, mixes up figures when many photos arrive together.

Claude Opus 4.5 and Claude Opus 4.6 suit this work. Both outperform previous Claude models at image processing and data extraction, and the gain is most noticeable when multiple images are in context, as with a multi-page notebook. The same two models can analyze video as well, with one preparation step: break the clip into frames and send those frames to Claude as images.